# Pairing session: turning on compaction for Claude Opus 4.6 on Amazon Bedrock

*Two developers are working on a recipe app that calls Claude through Bedrock's `bedrock-runtime` endpoint with the Anthropic Python SDK.*

**Mira:** The chat history keeps growing, and I want it summarized. Compaction on demand does that, but it's a beta. Which header do I set?

**Tomas:** None. On this endpoint the SDK calls Bedrock's InvokeModel API, as the `ant` CLI does, and InvokeModel takes betas from an `anthropic_beta` array in the request body.

**Mira:** So I have to build the body by hand?

**Tomas:** No, call `client.beta.messages.create` with `betas`, and the Python SDK places the names in the body. Send the beta's parameter as well, which for `compact-2026-09-04` is `compaction`.

```python
from anthropic import AnthropicBedrock

client = AnthropicBedrock(aws_region="us-west-2")

response = client.beta.messages.create(
    model="global.anthropic.claude-opus-4-6-v1",
    max_tokens=16000,
    betas=["compact-2026-09-04"],
    messages=[
        {"role": "user", "content": "Name the main entities for a recipe app."},
        {"role": "assistant", "content": "Recipe, Ingredient, and Step."},
        {"role": "user", "content": "Now suggest field names for Recipe."},
    ],
    compaction={"type": "summarize"},
)
print(f"Stop reason: {response.stop_reason}")
```

**Mira:** Can I upgrade the package while I'm here?

**Tomas:** Stay on the last major version before API version `2026-10-21`, installed with `pip install -U "anthropic[bedrock]<2"`, and pin it. The latest SDK sends `2026-10-21` by default. Claude Opus 4.6 and other models numbered 4.6 or lower don't support it on Bedrock, and such requests can return a 400 error.

**Mira:** Suppose we need another beta next month.

**Tomas:** Two lines change. Swap `compact-2026-09-04` for the new beta's name, and swap `compaction={"type": "summarize"}` for that beta's parameter.